**I remember the rule as "the Claude API keeps no conversation content by default, whatever the model." Is that still accurate?**

Only with an exception added. Conversation content, meaning your prompts and Claude's outputs, is not retained by default, but a group of models called Covered Models requires 30-day data retention unless your organization qualifies to use them with zero data retention. Covered Models appear among the things that legacy zero data retention (Legacy ZDR) does not cover, so holding that arrangement doesn't by itself remove the 30 days. The Legacy ZDR rule is set for each model individually. Look up the model you plan to call in Anthropic's model-specific data retention requirements, which name the Covered Models and give the rule for each.